A reduction of 85%+ in tool-definition tokens, with selection accuracy staying high, is what Anthropic's testing tended to show when tool definitions were loaded on demand instead of upfront. The saving matters to builders of Model Context Protocol (MCP) clients, because the client orchestrates the capabilities a server securely exposes and is responsible for managing context. Anthropic's April 2026 advice is to use progressive-disclosure patterns, and the one behind this figure is tool search, where the agent queries the tool catalog at runtime and brings in what it needs.